A parking-finder app has standardized on the Haiku family. To show open spots, it checks thirty garages through a custom tool, and its developer currently stitches the answers together across thirty model turns.

Programmatic tool calling collapses those turns. Claude writes code that calls the garage tool within a code execution container and returns only the garages with space. Among Haiku models, Claude Haiku 5.5 is the only one listed as supporting it. Claude Haiku 4.5 can mislead here: it accepts the `code_execution_20260120` and later tool versions, yet it does not support programmatic tool calling.

Platform choice is open. Claude Haiku 5.5 supports the feature through the Messages API on the Claude API, Claude Platform on AWS, Claude Models on Google Cloud (Anthropic managed), and Microsoft Foundry (hosted on Anthropic). The developer selects that model and includes the code execution tool at `code_execution_20260120` or later.